**Q: I've been begging the agent in my prompt to "reply only in JSON." Does the TypeScript Agent SDK have a proper way to define the shape of the result?**

It does. Structured output is configured with the `outputFormat` option of `query()`, which defines the output format for agent results. Its type is `{ type: 'json_schema', schema: JSONSchema }`, and it is `undefined` by default. Set `type` to `'json_schema'` and put your JSON Schema in `schema`:

```typescript
import { query } from "@anthropic-ai/claude-agent-sdk";

const schema = {
  type: "object",
  properties: { summary: { type: "string" } },
  required: ["summary"],
};

for await (const message of query({
  prompt: "Summarize this repository",
  options: { outputFormat: { type: "json_schema", schema } },
})) {
  console.log(message);
}
```

Keep it distinct from `outputStyle`, which has a similar name but isn't an `Options` field at all.